**Picking starting values for a landscaper's quoting agent**

A landscaping firm's agent fills in quotes through desktop estimating software, and its config file has a blank for how much work each model should put in. The firm runs Claude Opus 4.7 for some jobs and Claude Sonnet 4.6 for others.

That setting is `effort`, and internal benchmarking for the `computer_20251124` computer use tool suggests different defaults per model:

- Claude Opus 4.7: start at `high`. Drop to `low` for high-throughput or cost-sensitive workloads, such as the spring rush of routine mowing quotes.
- Claude Sonnet 4.6 and Claude Opus 4.6: start at `medium`, which gives the best ratio of accuracy to cost.

These three models support computer use only through `computer_20251124`, a version that requires a beta header. The recommendations are stated for that tool version, not for the `computer_toolset_20260801` toolset.